**Q: Format check: does a condensed part of a Clinical Trial Forecast report keep its original headings and figure links?**

A: Yes, the prompt requires it. The closing instruction of `condense_part.md`, in Anthropic's Clinical Trial Forecast skill (repository anthropics/life-sciences), is:

```
Keep the original heading and heading levels; keep `![…](figures/…)` lines you retain exactly as they are; keep bracket citations. Return `section_markdown` only.
```

The heading and the heading hierarchy therefore stay as they were. Some figures may be removed during cutting, but any figure line that remains must be unchanged. Citations in brackets are preserved, and the reply contains only `section_markdown`. The prompt also says that an output that does not start with a heading is rejected.